**Q: A teammate told me the Claude SDKs offer no help with JSON schemas, so all cleanup for structured outputs is manual. Our services are in Java and PHP, plus one in Rust. Is that right?**

No. The Claude SDKs include structured outputs helpers that transform schemas, and there are helper options for Java, PHP, and Ruby. Structured outputs is the Claude API feature that makes Claude's response follow a JSON schema sent with the request.

For your Rust service, pass the schema through `anthropic::json_schema::transform()` before sending it. That function moves constraints not supported by the API into field descriptions.

Manual cleanup applies to a raw schema that you send as is in `output_config.format`. Set `additionalProperties` to `false` on every object, drop non-JSON-Schema keywords such as OpenAPI's `nullable`, and remove unsupported features, which return a 400 error.